**Sometimes Claude Code's command prompt offers "Yes, and switch to auto mode" and sometimes it doesn't. What does it do, and what's the pattern?**

Selecting **Yes, and switch to auto mode** approves that Bash command and moves the session to auto mode, where a classifier model reviews actions instead of you. The Claude Code CLI adds the option to a Bash command's permission prompt when all of these hold:

* You run v2.1.247 or later.
* The session is in Manual (`default`) or `acceptEdits` mode.
* Auto mode is available.

PowerShell tool prompts don't include it. It's also missing from prompts forced by one of your `ask` rules or by a hook, since auto mode would still show those prompts and switching wouldn't remove them.